Marisol illustrates children's books and has logged every invoice this year in one file with four columns: date, client name, project and amount invoiced. She can find a single payment if she scrolls long enough, but she cannot say what she earned in total, which months were thin, or which publisher matters most to her income.

Claude can turn that file into a cleaned-up spreadsheet with a financial dashboard built around her business. She uploads the invoice file to a chat with Claude, explains that she freelances, and names what she wants to see: total income, a breakdown by month, and a list of clients ranked by who has paid her the most. Claude organizes the records, builds the dashboard and returns a spreadsheet file that she downloads and opens.